**Can Terraform tell me when the OAuth access token for an MCP server credential expires?**

It can when the expiry is known. On the `anthropic_beta_vault_credential` data source in the Anthropic Terraform provider (public beta), `auth.mcp_oauth.expires_at` gives the time the credential's access token expires, in RFC 3339 format. The attribute is absent if the expiry isn't known, so a configuration should not depend on it always being there.

`auth.mcp_oauth` has two more read-only attributes. `mcp_server_url`, a String marked Sensitive, is the URL of the MCP server that the credential authenticates against. `refresh` holds the refresh token configuration, if the credential supports token refresh.